`ant beta:sessions connect`, the ant CLI command that attaches a terminal to an existing Claude Managed Agents session, has a minimum version requirement: the CLI must be at version 1.32.0 or later. An installation older than that needs an update before it can use the command to follow a session's transcript or to open the session viewer with `--web`.